`GET /v1/compliance/organizations/{org_uuid}/user_preferences`, the beta Claude Compliance API endpoint that lists members' personal preferences, serves Enterprise organizations only. If `org_uuid` identifies any other kind of organization, the response is a 404. A Console organization and an organization on the Team plan are both examples of organizations that receive the 404 instead of a member list.